**Q: I already ran `ant auth login` on my laptop. Do I still have to paste an API key into my Python script for Claude Managed Agents?**

No. When the Anthropic Python SDK client is constructed with no arguments, it resolves credentials from the environment. It can use `ANTHROPIC_API_KEY`, `ANTHROPIC_AUTH_TOKEN`, or an `ant auth login` profile like the one you created.

```python
import anthropic

client = anthropic.Anthropic()
```

For local development this argument-free form is the preferred one, and it keeps a hardcoded key out of your script. The constructor does accept a key directly, but reserve that for the case where one specific key has to be injected:

```python
client = anthropic.Anthropic(api_key="your-api-key")
```